A team lead at an advisory practice is coaching a colleague who dreads telling clients that their portfolio lagged the market. The fictional Miller sample of `/pre-meeting` output, part of Anthropic's Claude for Financial Advisors plugin, shows one approach in its Talking Points & Anticipated Questions. The quarter trailed the blended benchmark by 0.3 points, driven by the international underweight, and the advisor is told to "say so first, and plainly." Next, the advisor cites the financial plan as the planning platform last ran it, in May: an 81% probability of success, with retirement starting in 2030. Likely client questions follow, each marked "Expect:" and paired with a prepared response. For "Why are we behind the benchmark?", the response is that the equity sleeve holds about 80/20 domestic to international against the model's 70/30. All of these figures are illustrative.